**The log says `IP validation failed` for an MCP server that I know is ours. How wide a range should I open in the tunnel proxy?**

As narrow as possible. For `mcp-proxy` in the Claude Enterprise MCP tunnel stack, first confirm that the address is legitimate, such as one in a Kubernetes Service range outside RFC 1918. If it isn't, don't allow it.

For a legitimate address, keep IP validation on and list the narrowest covering range in `upstream.allowed_ips`. Your list replaces the default ranges, so also include each private range that your other servers use:

```yaml
upstream:
  allowed_ips:
    - 10.0.0.0/8
    - 100.64.12.0/22   # example: a cluster Service range outside RFC 1918
```

Merge these lines into your configuration without a second `upstream` key, then apply the change.